An HR specialist keeps the employee handbook in one Google Docs file, divided into tabs for onboarding, travel, and equipment. He wants the wording made consistent throughout, a new tab added for remote work, and the travel tab moved to the front.

Claude for Google Workspace, the beta sidebar for Google Docs, Sheets, and Slides, can do part of this. In Google Docs it can read and edit the content of every document tab, so a request to align the wording across the handbook works. It cannot create, rename, or reorder tabs. He therefore adds the remote work tab, names it, and moves the travel tab by hand. Once the tab exists, he can ask Claude to draft the text inside it.